A platform engineer wanted one extra tool for a single run, so he listed only that tool in his request. The agent's usual tools were then missing from the session.

In Claude Managed Agents on Amazon Bedrock (beta), the list fields of an `agent_with_overrides` object, which changes an agent's configuration for one session, are full replacements and are not merged. The array he provides becomes the whole list, so it must contain the old entries plus the new one. An empty array or null clears the list, and omitting the field keeps the agent's value. The limits are 20 for `mcp_servers`, 20 for `skills` (skills folders) and 256 for `tools`. The `system` override holds up to 100,000 characters; null clears the system prompt and omission preserves it.

This example clears the MCP servers and system prompt but keeps skills and tools:

```json
{"type": "agent_with_overrides", "id": "<agent ID>", "mcp_servers": [], "system": null}
```